A computer science student spends most evenings chasing bugs and wonders how much of a working engineer's day will still look like that. Anthropic's 2026 Agentic Coding Trends Report answers with a prediction it labels "Evolution of abstraction." The forecast is that most of the tactical work of writing, debugging and maintaining code shifts to AI. Engineers, meanwhile, focus on higher-level work such as architecture, system design and strategic decisions about what to build.

The name comes from the report's history of programming, in which each abstraction layer, from machine code to assembly to C to modern high-level languages, reduced the gap between human thought and machine execution. Human/machine conversation is the latest step. The student should note two limits: Anthropic says "most" of the tactical work, not all of it, and the claim is a prediction.